**Q: My leadership wants examples of other companies that have done this. Any customer stories I can bring to our Cowork pitch?**

Claude Academy's "Set up and govern Cowork" page links to four customer guides. One explains how Jamf reached 89% active usage in eight weeks with Claude Enterprise in AWS Marketplace. Another describes how a $2 billion venture fund made Claude Cowork its shared firm infrastructure. A third shows how Zapier's marketing and engineering teams use Claude Cowork to delegate real work, and the fourth features HubSpot product and marketing leaders on scaling Claude Cowork.